Looking at logs for a database-migration agent, a developer sees that nearly every reply is short and proposes limiting replies to 16,384 tokens, since "almost nothing goes over."

Anthropic's data agrees that long turns are uncommon. In its internal repository-task runs with the output cap (the per-turn token limit) set to 128,000, the share of turns longer than 16,384 tokens was 0.56% for Claude Opus 5.5, 0.46% for Claude Fable 5.1 and 1.7% for Claude Fable 5.2 (303 of 17,750 turns). Rare turns still matter when one cutoff ends a multi-turn attempt, as it did in the Claude Opus 5.5 and Claude Fable 5.2 runs: Claude Fable 5.2 solved about 20% of tasks at 16,384 against 77.4% at 64,000. The developer should count affected tasks, not only affected turns, before lowering the cap.